Overnight, a content operations lead runs a job that splits each product brief among several LLMs. Some mornings one of the variations is blank, or comes back in a shape his code can't use, and he only notices when an editor complains.

This is a known failure mode of the orchestrator-workers pattern, in which a central orchestrator LLM delegates subtasks to worker LLMs. Workers may return empty or malformed responses. The Python implementation in the Claude Cookbook recipe of December 19, 2024 deals with it through validation, which catches worker failures and handles them, and the recipe counts this error resilience among the pattern's benefits. His job needs the same step: validate what every worker returns before using it. Retry logic for failed workers is a separate matter, which the recipe lists as an enhancement still to add.